**Questions and answers: what the corporate-legal `tabular-review` skill reads and asks**

The `tabular-review` skill belongs to the `corporate-legal` plugin in Anthropic's `anthropics/claude-for-legal` repository. It extracts the same data points from many documents into one table.

**Where do house preferences come from?**
Claude is told to load `~/.claude/plugins/config/claude-for-legal/corporate-legal/CLAUDE.md`, the practice profile, which supplies diligence structure, materiality thresholds and house format preferences.

**What else is loaded?**
For work on a specific deal, `deals/[code]/deal-context.md` in that same directory is read. An existing `.review-schema.yaml`, the file defining the typed columns, is loaded when the user has one.

**Must an in-house user pick a matter?**
Not by default. The skill checks `## Matter workspaces` in the practice-level CLAUDE.md. When `Enabled` is `✗`, the default for in-house users, practice-level context is used.

**What happens when workspaces are enabled but no matter is active?**
The skill asks which matter the work is for and offers two answers: run `/corporate-legal:matter-workspace switch <slug>`, or say `practice-level`.

**What changes with an active matter?**
Claude loads that matter's `matter.md` and writes outputs to `~/.claude/plugins/config/claude-for-legal/corporate-legal/matters/<matter-slug>/`. It is instructed never to read another matter's files unless `Cross-matter context` is `on`.

**How does the skill find the documents?**
The `--docs <path>` option names a local folder, a Drive folder ID or a VDR (virtual data room) path. Without it, the skill asks the user.

**Which other options fill in when omitted?**
Omitting `--output <xlsx|gsheets|csv>` prompts a question about format. Omitting `--sample <n>`, the sample size for the schema check, gives the default of 5.